**Our ingestion jobs fire on a timer and we'd rather they remember nothing between runs. How should they read Anthropic's compliance activity log?**

Window polling of the Compliance API Activity Feed fits that setup. Each run asks for activities within a time range, with `created_at.gte` as the start and `created_at.lt` as the end. It is the pattern to choose when three things hold: the pipeline runs on a fixed schedule, you prefer stateless workers, and replaying or overlapping windows is something you can tolerate. You have described the first two. Check the third, since overlapping windows return some activities twice, which you handle by deduplicating on the activity `id`. The alternative, cursor-driven reads, needs a durable place to store a cursor.